Business audiences should not have to read unnecessary legal jargon, so a legal response template is to be written in clear, professional language while still containing every legally required element. All variable content gets a placeholder, and a template intended for email also gets a subject line template. These drafting rules come from the Template Creation Guide within the legal-response skill (`/legal-response`), one of the skills in Anthropic's Legal Productivity Plugin.